**Project parameters and the "fix one" principle**

Anthropic's knowledge-work-plugins repository on GitHub contains a Bio-Research plugin for early-stage life sciences R&D. One of its skills, scientific-problem-selection, has a reference file titled "Skill 4: Parameter Fixation Strategy," which helps scientists decide strategically which parameters of a project to hold fixed and which to keep flexible.

A *parameter*, in this usage, is one of the choices that define a project. The skill lists eight common ones:

1. **System:** the organism, cell type, tissue or molecule
2. **Question:** the biological phenomenon under study
3. **Tool/Method:** the experimental approach
4. **Application:** the practical use or goal
5. **Output:** the form the results will take
6. **Collaborators:** the people the scientist will work with
7. **Timeline:** how fast the work must move
8. **Resources:** what is available or necessary

A fixed parameter must stay as it is, and a floating one could change. The core principle reads: "Fix one parameter; let the others float." The skill presents this as the answer to a paradox. Fixing too many parameters makes a project brittle, fixing too few causes paralysis, and constraints engender creativity.

The two errors are not treated as equally common. According to the skill, most failure modes in ideation involve fixing too many parameters at the outset, typically the system, the method and the application together. The opposite error shows up in statements like "I want to do impactful work in cell engineering," which the skill calls so broad that they cause paralysis. Its stated sweet spot is one meaningful constraint, with creativity working inside that boundary.